**A handover conversation about alert email on self-hosted Claude Managed Agents**

Priya was taking over a self-hosted Claude Managed Agents server from Tomas, and she opened the settings file to see how risk detection alerts reached the team.

"How many knobs are there?" she asked.

Tomas counted seven: `mail.host`, `mail.port`, `mail.from`, `mail.recipients`, `mail.username`, `mail.password` and `console.url`. She noticed that the file had no port line. He explained that `mail.port` falls back to `587` and that no other setting on the list has a default.

Priya wanted to know who received what. "There's one list," Tomas said. "Whoever is in `mail.recipients` gets every alert, and each recipient can see the others. The sender is the address in `mail.from`. Both settings are required."

"Suppose I clear out the recipients for a week and keep the rest?"

He advised against it. While any `mail` setting apart from the password remains, even just `mail.port` or `mail.username`, the server won't start unless `mail.host`, `mail.from` and `mail.recipients` are all there.

Her last question came from an old alert in the shared mailbox, which had nothing to click. Tomas said it predated this part of the file:

```yaml
console:
  url: https://cma.example.com
```

That address is where people open the console on the server, and the alerts link to it. The three required email settings don't include `console.url`, so the early alerts had gone out without a link. He added one warning for future edits: when a `console` section already exists, `url` goes inside it, because a file with two `console` sections stops the server from starting.